**Q: Need starter rules for a Claude support bot. What does Anthropic's sample restrict?**

Anthropic's Acme Insurance chatbot, a Python example for the Claude API, sets five guardrails (dos and don'ts for the assistant) in one prompt string:

```python
ADDITIONAL_GUARDRAILS = """Please adhere to the following guardrails:
1. Only provide information about insurance types listed in our offerings.
2. If asked about an insurance type we don't offer, politely state
that we don't provide that service.
3. Do not speculate about future product offerings or company plans.
4. Don't make promises or enter into agreements it's not authorized to make.
You only provide information and guidance.
5. Do not mention any competitor's products or services.
"""
```

The first two confine the assistant to what Acme sells. The remaining three rule out guesses about the company's future, unauthorized commitments and talk of competitors. For your own list, brand guardrails or support policies are good material.